Nobody is awake at 3 a.m. to click "approve", so a hospital-scheduling startup's on-call developer needs his dependency audit agent to run without waiting for a person. He also wants to know in advance exactly which calls it may make.

The Claude Agent SDK has two permission modes that run without routine prompts. With `permission_mode="dontAsk"`, the agent never prompts and anything not pre-approved is denied. The `auto` mode instead approves or denies each call at runtime with a model classifier.

Since he wants a fixed set of permitted calls, `dontAsk` fits. The Claude Cookbook scheduled repository reviewer makes the same choice in Python so that its tool surface stays fixed to the allow rules in `allowed_tools`:

```python
options = ClaudeAgentOptions(
    tools=["Read", "Glob", "Grep"],
    allowed_tools=[f"Read(/{repo}/**)", "Glob", "Grep"],
    permission_mode="dontAsk",
)
```

In this snippet, `repo` is the absolute path of the repository under review.